**Where can I run agents that notify my server?**

*Our team hasn't chosen between going direct to Anthropic and going through AWS. We want a callback when a long session stops for input. Does that requirement decide it for us?*

It doesn't, because both routes offer the feature on equal terms. The callbacks you describe are webhooks, which come through the Claude Managed Agents API. On the Claude API that support is in beta and covers all models, and Claude Platform on AWS lists the same beta status and the same coverage of all models. The event for your case is `session.status_idled`, which fires when the agent is awaiting input, such as a new user message or a tool permission approval. The required beta header is `managed-agents-2026-04-01`.